**I'm on the Free plan. Can I get a copy of everything I've done in Claude, or is that only for paying users?**

You can. Claude's data export, a downloadable copy of your account's data, is available to individual users on the Free, Pro, Max, and Ultra plans. It contains your conversation data, the user data for your account, and any voice recordings you've shared with Anthropic.

"Everything" overstates it a little, though. The original files you uploaded to Claude aren't in the export, so a spreadsheet or PDF you attached won't come back to you this way. Your saved Personal Finance dashboard isn't included yet either.